**Q: I assumed the desktop app runs web searches itself. Which switch do I flip in Claude Desktop to enable search on Microsoft Foundry?**

You don't need one. In Claude Desktop on third-party (3P), Web Search is a server-side tool, so your inference provider executes it and the desktop app does not. This provider-native search needs no Claude Desktop setting. Any setup happens with the provider, if the provider requires some.

It is available on these providers:

- Microsoft Foundry, on both hosting options
- Google Cloud's Agent Platform
- The Anthropic API
- Claude Platform on AWS
- Claude Models on Google Cloud (Anthropic managed)

The provider also supplies the search backend. Amazon Bedrock is not on the list, because it has no native Web Search.